**Users keep getting kicked out of Claude for Intune seconds after signing in. What's the likeliest cause?**

Most often, no Intune app-protection policy applies to the affected employee. Work through these six checks:

1. An iOS/iPadOS app-protection policy includes the custom app `com.anthropic.claudeforintune`.
2. That policy is assigned to a user group the employee belongs to.
3. No excluded group or assignment filter drops the employee.
4. The policy covers all device types, not just Intune-managed devices.
5. The employee holds a Microsoft Intune license.
6. About 30 minutes have gone by since your last change.

Also confirm that admin consent for Claude for Intune was granted in Microsoft Entra. Missing consent is the less common cause, and fixing one problem can reveal the other.